**An error instead of a reply after pasting a Foundry URL into Claude Code's resource variable**

Someone configuring Claude Code for Microsoft Foundry may put the whole endpoint URL, or its host name, into `ANTHROPIC_FOUNDRY_RESOURCE`. No startup warning flags the mistake. Claude Code refuses the value before sending a request, and the session displays an error in place of Claude's answer. Setting the variable to just the resource name and restarting Claude Code clears it. The message to look for begins:

```text
API Error: ANTHROPIC_FOUNDRY_RESOURCE must be a Foundry resource name
```